A small business owner who sends a prospect a line like "We helped a similar company cut costs 30%" has put their own name behind that figure and will have to stand by it when the two get on a call. If the number is false, the trouble is substantive and cannot be waved off as a matter of wording. Anthropic's small-business plugin, in the anthropics/knowledge-work-plugins repository on GitHub, names this failure mode in the gotchas file of its outreach-composer skill, under the heading "an invented result."